Priya manages a dental office whose current pay period begins in the last week of one month and ends in the next. She also has a new hygienist who started partway through and a receptionist out on leave. She wants to jump straight to the hours.

Step 1 of the payroll-prep skill, part of Anthropic's small-business plugin, comes before any hours. It has Claude confirm the pay period's start and end dates, the pay date and who is in the run. The reason is concrete: a wrong period duplicates or skips a week of someone's pay, and that mistake is surprisingly easy when a period straddles a month end, as Priya's does.

The same step confirms the roster: new hires who started mid-period, anyone terminated and anyone on leave. The hygienist and the receptionist both get settled here, before timesheets are pulled.